The `workers_polling` field, returned by `GET /v1/environments/{environment_id}/work/stats`, counts how many workers in a self-hosted Claude Managed Agents environment (beta) have polled within the last 30 seconds. A worker whose most recent poll is older than that isn't included in the number. The field exists for alerting on liveness, so a monitoring tool can watch it to tell whether workers are polling the queue.